**Memory versions can be read, listed and redacted, but have no delete call**

A developer searching the Anthropic TypeScript SDK for a method to delete, update or create a memory version will not find one on the beta `memoryVersions` resource. The available operations are retrieving a version, listing a memory store's versions, and redacting a version. Redaction is a POST to the version's URL with /redact on the end, and the result is a `BetaManagedAgentsMemoryVersion`. The call is `client.beta.memoryStores.memoryVersions.redact`, made on the SDK client `client` with the version's ID and request parameters (`params`).

```ts
// POST /v1/memory_stores/{memory_store_id}/memory_versions/{memory_version_id}/redact
client.beta.memoryStores.memoryVersions.redact(memoryVersionID, { ...params });
```